Thinking blocks from Claude Haiku 5.5 depend on the conversation history staying as it was: changing an earlier turn invalidates them. This is a breaking change from Claude Haiku 4.5. It applies to applications that send thinking blocks back to the Claude API in later requests. Those applications must keep the conversation append-only, meaning that new turns go at the end and the turns already there are left unmodified.